**Submit new** begins a plugin submission in the developer portal for Anthropic's directory at claude.ai/directory/manage. When the portal asks **What would you like to submit?**, the developer selects **Plugin bundle**. Five steps follow in order: **Source**, **Listing details**, **Data handling**, **Compliance**, and **Review and submit**. On the last step, selecting **Submit for review** sends the submission.